Habit made the developer of a climbing-gym app write `results, err :=` when fetching the route descriptions that Claude had produced in bulk. The Go compiler rejected the line, leaving the question of where a failure would be reported.

For the Message Batches API on Claude Platform, the Go SDK method `client.Messages.Batches.ResultsStreaming` returns a single value, a stream, with no error beside it. `stream.Next()` advances through the results and `stream.Current()` returns the one at hand. `defer stream.Close()` closes the stream when the function exits. The failure check comes last: once the loop ends, `stream.Err()` reports whether reading went wrong.

```go
stream := client.Messages.Batches.ResultsStreaming(ctx, batch.ID, anthropic.MessageBatchResultsParams{})
defer stream.Close()
for stream.Next() {
    result := stream.Current()
    fmt.Println("route:", result.CustomID)
}
if err := stream.Err(); err != nil {
    log.Fatal(err)
}
```

Results come in any order, so the app identifies each route by `result.CustomID`.